The storage layer behind a developer's Model Context Protocol (MCP) server occasionally crashes while looking up a background job, and he replies with the bare word "error". Client authors cannot tell whether they sent something wrong or the server broke. SEP-1686 (Tasks, created 2025-10-20) separates those cases by code. A receiver, the side that executes a task, MUST report internal errors with JSON-RPC code `-32603` (Internal error), while cases such as an invalid `taskId` or cursor use `-32602` (Invalid params). Receivers also SHOULD write informative messages that describe the cause of the error, so his one-word reply should say what went wrong. SEP-1686 records the experimental tasks feature of the `2025-11-25` specification; the draft specification moves tasks to the `io.modelcontextprotocol/tasks` extension.